An operations lead at a furniture maker is writing a short note for coworkers about connecting their task boards to Claude. She wants to state how many separate actions the connection offers and what kinds they are.

The Trello connector for Claude, as listed in the Claude marketplace, provides 15 tools. Their names sort them into three groups. Eight begin with trelloRead, such as trelloReadBoard and trelloReadCard, and are the read tools. One, trelloSearch, is the search tool. Six begin with trelloWrite, such as trelloWriteBoard and trelloWriteCard, and are the write tools. Eight plus one plus six gives the total of 15. Her coworkers need not memorize the names, since the listing says the Trello MCP server lets Claude interact with boards, cards and tasks using natural language.